`audit.jsonl`, the session audit log that Claude Desktop on third-party (3P) writes for Claude tab sessions running on the device, holds the conversation's content and isn't encrypted. Its protection at rest depends on the device's full-disk encryption, such as FileVault or BitLocker. The app doesn't send the file off the device. Administrators can't disable the log or alter what it records: no configuration key does either, and that includes `otlpContentCapture`.